A kayak rental comparison bot answers "which outfitter opens earliest on Sunday?" in one line, yet the request consumes far more tokens than the question suggests. Its tool entry on the Messages API reads:

```python
tools=[{"type": "web_search_20250305", "name": "web_search"}]
```

The version string explains it. `web_search_20250305` is the basic version of the web search tool, and it loads every search result into Claude's context window, even when much of the content is irrelevant to the request. It has no dynamic filtering, the mechanism in which Claude writes and runs code to trim results before they reach the context.

Dynamic filtering comes with `web_search_20260209` and later, on Claude 4.6 and later models and Claude Mythos Preview. Those versions are by default not eligible for Legacy ZDR (Zero Data Retention), EFS ZDR or HIPAA readiness. Claude Models on Google Cloud (Google managed) offers only the basic version.